To make alerts look friendly in the inbox, a developer at an online language school typed an address with a label in front, in the style `Tutor Alerts <alerts@example.com>`. Her tutoring agents run on a self-hosted Managed Agents server, where risk detection reviews sessions and sends email about new high-risk ones. After the edit, the server log shows:

```
must be one plain email address
```

A self-hosted Managed Agents server gives this mail settings error when it needs a single bare address. The form to write is `local@domain`, with the display name left off, so her value becomes:

```
alerts@example.com
```

The `check-mail` command also reports this error, since it is a mail one. She finishes the fix by restarting the server.